An engineer building a research-paper digitizer wants table positions that do not depend on image size. His prompt to Claude says "Return bounding box coordinates between `0` and `1000`," and the boxes he draws from the answers fit the tables poorly.

That prompt asks for normalized coordinates, meaning values on a fixed scale instead of real pixel positions. Claude's image location through the Claude API does not work well with that request. It works best with absolute pixel coordinates that the prompt asks for explicitly:

```text
Return the bounding box of each table as [x1, y1, x2, y2] (top-left and bottom-right corners) in pixel coordinates.
```

If his database still needs size-independent values, he does the normalization in his own code afterward. The divisor should be the dimensions of the image as Claude resized it, not the dimensions after Claude pads the bottom and right edges.